**Q: Is cache diagnostics still a beta thing in Go? I'd rather not build on it until it's generally available.**

It reached general availability (GA) in the Anthropic Go SDK on 2026-09-28. Version 1.76.0 of anthropic-sdk-go made cache diagnostics GA under the name `diagnostics`, and the release placed it in two spots. One is `MessageCreateParams`, the parameters for creating a message, and the other is `Message`, the message object itself. If your project is pinned to 1.75.0 or an earlier release, upgrade to 1.76.0 or later to get the GA form of the feature.